**Q: I assumed `x` on a footer row in Claude Code just hides the row. Is that right?**

Only when the thing behind the row has finished running. The `x` key is the default for `footer:close`, an action in the `Footer` keybinding context, which covers footer indicator navigation. What it does depends on the state of the selected agent or workflow:

- If the agent or workflow is still running, `footer:close` stops it.
- If it is no longer running, `footer:close` dismisses its row.

So pressing `x` on a live agent stops that agent. When all you want is to deselect the row, press Escape, which runs `footer:clearSelection`. You can move `footer:close` to another key in a `Footer` block of `~/.claude/keybindings.json`.